A malformed ID that is not a valid UUID, a real organization that sits outside your parent organization's tree, an organization nobody knows, and a parent organization with no access to the endpoint are four different problems. When you request an organization's enforced settings, all four produce one indistinguishable result, so your code cannot infer from it that the organization is absent or present. That shared result is the 404 Not Found returned by Get effective organization settings in Anthropic's Compliance API.